An MCP tunnel has a clear limit on when it is worth setting up. Its job is to give Claude a path to a private Model Context Protocol (MCP) server, so a server that is already reachable from the internet doesn't call for one. Connect to that server directly, for example with the Messages API MCP connector. The rule applies in Claude Enterprise and on Claude Platform, where tunnels are in research preview.